Destroying or replacing an MCP tunnel archives it, and by default Terraform will not do either. Removing or replacing a tunnel therefore takes two steps in order: apply a change that turns the safeguard off, and only afterwards carry out the destroy or replacement. The safeguard is the `deletion_protection` boolean on `anthropic_beta_tunnel` in the Anthropic Terraform provider, whose default is `true`. The first step sets:

```terraform
deletion_protection = false
```